Mei-Ling is a data science lead at a publishing house, where her group runs a mix of hard analytical jobs and routine ones. Before reassigning any of them, she wants to hear from the people who made the models about which jobs need the strongest one.

In the on-demand webinar "Building with the Claude 5.5 Family," Anthropic's research team walks through how Claude Opus 5.5 and Claude Sonnet 5.5 were built and what the team found in testing. The session then connects those findings to a practical choice: which tasks to run on each model. It separates workloads that still gain the most from frontier intelligence from those that are ready to run faster and cheaper. Lucas Gonzalez, Research Product Manager at Anthropic, is one of the featured speakers. Because the session is on demand, Mei-Ling can watch it before sorting her group's jobs.